Marisol runs the website for a furniture retailer and has taken over several Claude Managed Agents deployments. Each one sends a product photo to the agent when a session starts, and she wants to know where those photos come from.

The Anthropic Terraform provider, which is in public beta, answers this through its `anthropic_beta_deployments` data source. Each deployment in `items` has `initial_events`, the events sent to every session immediately after creation. An image in an initial user message is described by the read-only block `items.initial_events.user_message.content.image.source`, which has three nested attributes:

- `base64`, for encoded image data
- `file`, for a previously uploaded file
- `url`, for an address to fetch

Because the block is read-only, Marisol uses it to inspect a deployment's image origin. She does not set values there.